On Monday mornings, an alarm on Aisha's phone reminds her to open the kitchen staff channel of her catering business and ask Claude for the same weekly rundown. When she is out at an event, she forgets, and the rundown never gets requested.

Work that repeats like this can be put on a schedule in Claude Tag. A weekly request such as Aisha's is recurring work, so scheduling is the capability that matches her phone-alarm workaround.

Claude Academy covers it in the course "Introduction to Claude Tag", in the lesson "Put recurring work on a schedule". To find it, Aisha opens the course and looks under "Shape how Claude works in your channels", where it is the third and last lesson. The two lessons before it cover memory and instructions, and proactivity, which lets Claude reply without being tagged.